Visual Studio Code, JetBrains IDEs and Neovim are among the popular development environments that an agentic coding solution can integrate with, a point that matters to enterprise teams needing flexibility in where their tools run. Anthropic's Code Modernization Playbook lists these three when describing the integrations that solutions like Claude Code provide.